A request to raise a spend cap in Claude Enterprise can sometimes sit for days when it is made in the product, because the Owners who approve it are usually not the people who hold the budget. Large organizations commonly send these requests through their own ticketing system instead. What supports that arrangement is an interface that lists requests, approves or denies them, and sets limits: the Spend Limits API, within the Claude Enterprise Admin API, which is in public beta.